**How to get started with the Claude iOS app**

These steps follow the app as Anthropic described it when it launched on May 1, 2024.

1. **Download it.** The Claude iOS app is on the Apple App Store. Users across all plans, including Pro and Team, can download it free of charge.

2. **Continue an existing conversation.** The app syncs with web chats, chat history included. A discussion started in a browser can be picked up in the app at the point where it stopped. Anthropic said the experience matches Claude on mobile web.

3. **Add an image or a file.** The app has vision capabilities, meaning that Claude can work with visual input. There are three ways to supply material: choose a photo from the library, take a new photo, or upload a file. Anthropic listed the benefits as real-time image analysis, contextual understanding and mobile-centric use cases on the go.

4. **Try the tasks that early testers favored.** Anthropic reported that early testers found the app exceptional for three things: brainstorming ideas on the go, getting quick answers to questions, and analyzing scenes and images from the real world.

Steps 3 and 4 meet in a simple exercise. A user photographs a scene with the app and asks Claude a question about it, which is the real-world image analysis that the testers singled out. Because history syncs across devices, the same chat can be resumed later on the web.